**Q: My shopping bot forgets everything between visits. A customer gave it their size and budget last week, and today it asked again. Does Anthropic offer something for this, or do I have to build it myself?**

If the bot runs on Claude Managed Agents, use Memory, which was part of the public beta as of April 24, 2026. It addresses agents that start every conversation from scratch. You create a memory store, a named container of text files, and attach it to the customer's sessions. It works like a shared notebook for that customer: Claude writes relevant notes to the store during a session, and the notes are still there when the same person returns. Details such as size, budget or materials to avoid carry across sessions, so the customer doesn't have to repeat them.